**Worked example: two platforms and the Lindqvist household**

Suppose an advisor runs the portfolio-rebalance-review skill from Anthropic's Claude for Financial Advisors plugin for the Lindqvist household, with both Addepar and Orion Connect available. Either could supply holdings and performance, so the skill's Ask-Once, Then Route Convention governs the order of moves.

1. Claude says it is looking for the household in Addepar and will ask which platform is the book of record, meaning the system to use for this household's holdings and performance, as soon as the search returns.
2. It runs a single household or entity search in Addepar, with nothing that returns holdings or performance.
3. The name does not resolve. The skill does not allow a look in Orion at this point, because which platform holds the household is the advisor's to say. Claude asks: "I couldn't find a Lindqvist household in Addepar — is Orion their book of record, or do they go by another name?" A match, several candidates or an unreadable error would have led to the book-of-record question too, with any candidates included in it.
4. The advisor names Orion. Before any call to Orion, Claude opens its reply by offering text to paste into Settings → General → Instructions for Claude:

> For the [household] household, treat [system] as the book of record for portfolio holdings and performance. Don't ask me to choose again for this household.

Claude can't write those settings, so the skill bars it from offering to save the text or saying it has. The review then proceeds in Orion only, never merged with Addepar.

Had a custodian been one of the choices, Claude would have said what each system gives and recommended neither. A custodian's figures cover only the accounts it holds, so a household with accounts elsewhere gets partial totals from it.